**Q: I'm in real estate investing, and a colleague said Crunched made one investor's deal work ten times faster. Is that accurate, and what was the work?**

Your colleague has it right, for one specific task. Anthropic's case study on Crunched, an AI Excel analyst built on Claude, reports that a real estate investor cut a deal-specific task from 10 hours to 1 hour, a 10x speed improvement. The task combined automated model building with web-based company research. The case study's headline figure describes the core workflows of a $100M real estate transaction analysis falling from 10+ hours to 1 hour. Those workflows included tenant research, valuation model building and analysis error validation.